The admin analytics dashboard in Claude Enterprise, as Anthropic described it on July 2, 2026, shows usage and cost by group and by user. Output such as artifacts created, files edited, and skills and connectors used appears directly next to its cost. Admins can filter the view by the SCIM groups their IT team already manages, which makes the breakdown follow the organization's existing org chart.